To turn on the Compliance API for an organization from a shell, send a JSON body with `state` of type `enabled`, along with the `Content-Type`, `anthropic-version` and bearer `Authorization` headers:

```bash
curl https://api.anthropic.com/v1/organizations/compliance_settings \
    -H 'Content-Type: application/json' \
    -H 'anthropic-version: 2026-10-21' \
    -H "Authorization: Bearer $ANTHROPIC_API_KEY" \
    -d '{"state": {"type": "enabled"}}'
```

Capture of organization activity events begins as part of the same change. The curl command calls `POST /v1/organizations/compliance_settings`, the Claude API endpoint named Update Compliance Settings, which is listed under beta.